The deploy step of the Agent Skills lifecycle has two actions. The organization uploads the Skill through the Skills API (`/v1/skills`) of the Claude API, which provides workspace-wide access. It also documents the Skill in its internal registry, a catalog the organization maintains itself, recording the Skill's purpose, owner, and version.